**Why a Bash command may still write to a read-only folder**

In a Claude Desktop SSH remote session, a command that Claude runs with its Bash tool can sometimes write under an `allowedWorkspaceFolders` entry that has `mode` `ro`. The path may include one of `* ? [ ] ( ) { } | +` or a double quote, the command may appear in `sandbox.excludedCommands`, or the folder may be listed via a symbolic link. Use real paths for read-only folders and place them outside writable entries. What blocks such writes otherwise is Claude Code's sandbox, on hosts where it runs.